**Starting a fresh Node project: what do I install for Claude Managed Agents, and can I work out method names from the REST examples?**

Install the Anthropic TypeScript SDK and use its default export:

```bash
npm install @anthropic-ai/sdk
```

```typescript
import Anthropic from "@anthropic-ai/sdk";

const client = new Anthropic();
```

Managed Agents sits under the client's `beta` namespace: `client.beta.environments` for environments, `client.beta.agents` for agents and `client.beta.sessions` for sessions.

As for working out names, don't. A cURL request shape, or a call in another language's SDK, is not a basis for extrapolating the TypeScript binding. When you need a class, method, namespace, field or behavior that you haven't seen written in TypeScript, look it up in the TypeScript SDK repository or on the relevant docs page.